**Speaking a prompt to Claude inside Office apps**

Someone working in Excel, PowerPoint, Word, or Outlook who would rather say a request to Claude than type it can use the microphone icon in Claude's chat input. The feature behind that icon is called dictation, and it is part of the Claude for M365 add-in. It works in all four applications, provided the user runs the desktop version and belongs to an organization that uses direct Claude authentication rather than a third-party platform.